**Tuning prompt caching without invalidating thinking**

A developer who adjusts prompt caching partway through a Claude Opus 5.6 conversation may worry about the thinking blocks already in the history. On models with preserved thinking, the Claude API checks each returned block against the system prompt, tools, and messages that came before it, and an edit there makes the thinking invalid. That test is called the prefix check. Instructions about where to cache are exempt, since they aren't content that Claude reads. The exempt instructions are the `cache_control` markers.